**What does the JSON for Claude Code's `managedMcpServers` look like, and can I put our API key in there?**

The value of this managed setting (v2.1.259 or later) is an object keyed by server name. Each entry is shaped like an HTTP or SSE server in a project `.mcp.json`, with optional `headers` and `oauth` members:

```json
{
  "managedMcpServers": {
    "search": {
      "type": "http",
      "url": "https://search.example.com/mcp"
    },
    "records": {
      "type": "http",
      "url": "https://records.example.com/mcp",
      "headers": {
        "X-Records-Key": "key-issued-for-all-claude-code-users"
      }
    }
  }
}
```

A key in `headers` works, but anyone able to read the managed settings on the machine, the user included, can read it. Use a credential issued for that entire audience, or omit `headers` and have each user sign in with OAuth.